An operations engineer named Felix moved his team's meeting bot into a container. The bot joins Zoom calls as before, but it now captures no sound at all.

The Zoom plugin's `meeting-sdk/linux` skill attributes no audio in Docker, for a bot on the Zoom Meeting SDK for Linux, to a missing PulseAudio config. The fix is to create `~/.config/zoomus.conf`. The skill explains that raw audio requires PulseAudio and this config file even in headless environments, and it calls this the top issue for raw audio in Docker. Its setup commands are:

```bash
apt-get install -y pulseaudio pulseaudio-utils

mkdir -p ~/.config
cat > ~/.config/zoomus.conf << EOF
[General]
system.audio.type=default
EOF

pulseaudio --start --exit-idle-time=-1
pactl load-module module-null-sink sink_name=virtual_speaker
pactl load-module module-null-sink sink_name=virtual_mic
```

The last two lines create virtual audio devices.